A company that plans to submit batches on Claude Platform should check whether its organization has Legacy Zero Data Retention (ZDR) before picking a workspace. Without Legacy ZDR, batch prompts and responses are kept by Anthropic somewhere other than the organization's own storage bucket. With Legacy ZDR, new batches are turned away. Both outcomes apply to workspaces that have Enterprise Frontier Safeguards (EFS) turned on.